Equipped Skills and equipped MCP servers both appear in the agent configuration of the Agent Skills architecture on Claude Platform, next to the core system prompt. Their locations differ. The contents of Skill directories, such as `skills/pdf/` or `skills/docx/`, live in the file system of the agent's virtual machine, which has Bash, Python and Node.js. The equipped MCP servers connect outward to remote MCP servers located elsewhere on the internet.